**Replacing a list of prohibitions in the prompt**

A greenhouse-monitoring app connects Claude to a vendor's server that offers a dozen tools, though the app only needs two readings. The developer's workaround is a system prompt paragraph naming every tool Claude should leave alone.

The MCP connector, Claude's beta feature for calling remote Model Context Protocol servers from the Messages API, supports an allowlist in the request itself. An MCPToolset is the object in `tools` that configures one server's tools. The developer disables tools by default and enables the chosen ones by name:

```json
{
  "type": "mcp_toolset",
  "mcp_server_name": "example-mcp",
  "default_config": {"enabled": false},
  "configs": {
    "tool1": {"enabled": true},
    "tool2": {"enabled": true}
  }
}
```

Here `tool1` and `tool2` stand for the two reading tools, and `example-mcp` is the `name` given in `mcp_servers`. Every tool missing from `configs` stays disabled. The request carries a current beta header, for example `mcp-client-2025-11-20`.